**How to set up a TypeScript Agent SDK project the way `/new-sdk-app` does**

These steps follow the TypeScript path that the `/new-sdk-app` command, from Anthropic's agent-sdk-dev plugin, lays out for Claude when it creates a Claude Agent SDK application.

1. **Settle the tooling.** The commands below use npm, but the command has Claude name the tools it intends to use and confirm them with the user first. A user might want pnpm or bun instead, and that preference is to be respected throughout.

2. **Initialize the project.** Create the project directory if it does not exist, then run:

   ```bash
   npm init -y
   ```

   Set the type in `package.json` to "module" and add scripts, one of them named "typecheck". Create a `tsconfig.json` with proper settings for the SDK.

3. **Install the SDK.** The npm package is `@anthropic-ai/claude-agent-sdk`:

   ```bash
   npm install @anthropic-ai/claude-agent-sdk@latest
   ```

4. **See which version arrived.** Read it from package.json or run:

   ```bash
   npm list @anthropic-ai/claude-agent-sdk
   ```

5. **Write the starter file.** Either `index.ts` or `src/index.ts` is acceptable, and it contains a basic query example.

6. **Prepare the environment.** Create a `.env.example` file with this placeholder line:

   ```
   ANTHROPIC_API_KEY=your_api_key_here
   ```

   Add `.env` to `.gitignore`. The command also has Claude explain how to obtain an API key from https://console.anthropic.com/.

7. **Type-check.** Run `npx tsc --noEmit` and correct every error it reports before treating the project as finished.